Having just added Greenhouse to Claude, Lena, an agency recruiter new to AI assistants, stares at the empty chat box and wonders what kind of request will actually work.

The Greenhouse connector's listing in the Claude marketplace, which presents the official Greenhouse MCP server, gives three example prompts. One searches the pipeline: "Which candidates for the backend engineer role have been in Onsite for more than two weeks?" Another summarizes interview feedback: "Summarize the scorecards for Priya's final round". The third creates something new: "Create an opening for the new Design Lead role in our London office." Each is an ordinary sentence naming a role, stage, person or office. Lena can follow the same pattern with her own jobs and candidates.